While preparing to translate an old library, a volunteer maintainer called Kwame finds code paths that can never run. He plans to carry them across unchanged and wants a way to check that the port really does so. Anthropic's code-migration-kit-with-claude-code faced this in its first dogfood run, kept in examples/run1-toml, where the Python library toml 0.10.2 was migrated to TypeScript. The run's posture was to port dead code 1:1, written in selection.md as "port-dead-code-1:1". The stress-test file, encoder.py, scored partly because it contained two dead branches: a Python 2 guard at line 87 and an unreachable list branch at line 260. With both in the file, the stress test could check that posture. Kwame's equivalent step is to list his dead branches by line number and favor a trial file that holds some.